**JSON errors from a hook that exits 0**

*My Claude Code hook exits 0, so it succeeded. Why does the notice still complain about JSON?*

Exit code 0 doesn't rule out these errors, since both kinds can occur on a clean exit. A JSON validation message means that the hook's stdout parsed as JSON but failed schema validation. A JSON parse message means that stdout looked like a JSON object but wasn't valid JSON.

To fix a parse failure, stop assembling the payload by string concatenation. Build it with a JSON encoder such as `jq`, so that quotes and backslashes inside values are escaped.